SDKs, environment variables, headers, and API endpoints that an integration relied on before September 16, 2025 were identical after that date, so the integration kept running unmodified. The things that did change that day were product names and site URLs. The event was Anthropic's unification of its developer offerings under the Claude brand.